`--spawn <mode>` tells `claude remote-control`, the server mode of Claude Code's Remote Control feature for using local sessions from other devices, how to create sessions. With `same-dir`, the default when no mode is saved, sessions share one copy of your files, so their edits can conflict. With `worktree`, each on-demand session gets its own git worktree, which requires a git repository or a `WorktreeCreate` hook. The `session` value is single-session mode: it serves exactly one session, rejects additional connections, and is set at startup only.

```bash
claude remote-control --spawn worktree
```